**Keeping the search key off end-user devices**

An organization running Claude Desktop on third-party (3P) through its own inference gateway can keep the search key entirely server-side, provided the gateway is able to execute searches. The model issues a `web_search_20250305` request, the gateway catches it, runs the query against its configured backend, and returns results to the app. This arrangement is called gateway-side search. With LiteLLM proxy server, it needs a search backend configured in the proxy and `websearch_interception` enabled in `callbacks`.